A titling or beneficiary value borrowed from another system must not be passed off as the custodian's record. Such borrowing is allowed when the custodian connector is not live or the custodian leaves out an account's beneficiaries: the portfolio platform, the alternative-investments platform, the balance sheet held by the estate platform, or the advisor can fill the gap. The condition is attribution, with each value labeled by whichever platform or person provided it. This is how Step 4 of the estate-and-tax-brief skill, in the Claude for Financial Advisors plugin from Anthropic, handles missing custodian data.